**Writing the help pages behind a connection form**

Olu writes customer guides for an accounting product whose Claude connector asks each customer to type in their own credentials. He expects people to wonder where those values come from.

With the `custom_connection` authentication type (credentials entered at connection time), the form that Claude shows links to pages the developer supplies. One tells the customer where to find their server URL. The other tells them how to get the credentials.

The credentials page must explain two things: how a customer creates an OAuth client for Claude in the product, and how they register this redirect URI:

```
https://claude.ai/api/mcp/auth_callback
```

Olu's team names the page each field should link to when it emails `mcp-review@anthropic.com` to use this flow.